**We have hundreds of integrations, and a typical conversation touches two. Must the whole catalogue be declared up front to protect preserved thinking?**

No. Preserved thinking on the Claude API (Claude Fable 5.2 and others) checks `thinking` blocks against the `tools` already sent, but there is a safe way to add one. Leave not-yet-enabled tools out of `tools`. On the turn one becomes available, append it with `defer_loading: true` and announce it with a `tool_addition` block in an appended `role: "system"` message. This needs the beta `mid-conversation-tool-changes-2026-07-01`, and the message must follow a user message.

The same steps cover a tool that connects later: an MCP server, a plugin, or a permission granted mid-session. Never append a regular, non-deferred tool. If tools may be used, include one non-deferred tool from the first request.